`AsAny()` is the method that unpacks a `ContentBlockUnion`, the flattened struct that the Claude Go SDK uses for each item of `resp.Content`. It hands back the concrete variant, which Go's type tools can then test. An assertion to `anthropic.TextBlock` exposes the reply text in `.Text`; a type-switch case on `anthropic.ToolUseBlock` catches tool calls.

```go
for _, block := range resp.Content {
    if text, ok := block.AsAny().(anthropic.TextBlock); ok {
        fmt.Println(text.Text)
    }
}

for _, block := range resp.Content {
    switch variant := block.AsAny().(type) {
    case anthropic.ToolUseBlock:
        fmt.Println(variant.JSON.Input.Raw())
    }
}
```